A vendor of greenhouse climate-control software sells to growers who already have accounts with different cloud providers. Its advisor relies on Claude reasoning before it answers, and the product lead asks whether that is production-ready everywhere or in beta on some clouds.

The feature is thinking, set through the `thinking` request field, and its status is stable on each of these platforms:

- Claude API
- Claude Platform on AWS
- Amazon Bedrock
- Amazon Bedrock (bedrock-runtime)
- Claude Models on Google Cloud (Anthropic managed)
- Claude Models on Google Cloud (Google managed)
- Microsoft Foundry

Thinking is also eligible for zero data retention (ZDR), though restrictions apply to Covered Models. Some options within the field are still in beta: `block_binding` and the `display` values `"updates"` and `"titles"`. Accepted `type` values vary by model; Claude Opus 5.6, for instance, accepts only `"adaptive"`.